**`@Claude what can you access from this channel?`**

This message, posted in a Slack channel, asks Claude Tag (Claude in Slack) to report what it can reach from there:

```text
@Claude what can you access from this channel?
```

If your work needs something that's missing, such as the issue tracker or GitHub, an admin can add that connection. Several common prompts run without any connection at all: scratch questions, digests of channels you don't follow, weekly status digests, and thread handoffs to a teammate.